Screenwriters using a script-feedback tool choose a Claude model from a dropdown. The tool gives deep notes on a draft and then wants lighter handling for small follow-ups, and the developer needs to know which dropdown entries allow a mid-chat switch on the Claude API.

Per-message effort, which sets a new effort level through a `system` message while keeping the cached prefix, is in beta in the Messages API for these ten models on the Claude API:

- Claude Fable 5.2 and Claude Fable 5.1
- Claude Mythos 5.2 and Claude Mythos 5.1
- Claude Opus 5.6, Claude Opus 5.5 and Claude Opus 5
- Claude Sonnet 5.6 and Claude Sonnet 5.5
- Claude Haiku 5.5

Requests need the `mid-conversation-output-config-2026-07-01` beta header. An unsupported model such as Claude Fable 5 returns a 400 error: `output_config.effort requires a model that supports per-turn effort; this model does not`.